Writing a custom system prompt for Claude Code or the Claude Agent SDK, or leaving the system prompt out, means Claude Opus 5 receives no built-in guidance on delegating to subagents. Since Claude Opus 5 launches these helper agents more readily than prior models, the developer should then add such guidance by hand, for instance telling it not to delegate work that a handful of tool calls would finish. The one configuration in which Claude Code contributes a delegation instruction itself on this model is the `claude_code` system prompt preset.